**Rolling updates raise the Claude apps gateway's connection demand**

During a rolling update, new Claude apps gateway replicas start while old ones are still running, and each one can open up to `store.max_connections` Postgres connections. On Cloud Run, and on Amazon ECS with default settings, the number running can double for that time. Connection pool sizing therefore uses the peak replica count: those rolling-update extras added to the autoscaling maximum, or added to the ordinary replica count where autoscaling is not used.